`/ip-legal:invention-intake` is the command in Anthropic's claude-for-legal IP Counsel Plugin that gives an invention disclosure a first-pass screen. The disclosure is passed as the argument:

```
/ip-legal:invention-intake [disclosure]
```

The screen looks at six things: novelty, obviousness, §101, bar dates, detectability and strategic value. Like every output of the plugin, the result is a draft for attorney review and not a legal conclusion.